Priyanka maintains an internal HTTP wrapper for a publishing house. She is adding a function that removes files from the company's Claude setup and needs to decide which header fields the function must always fill and which it may leave empty.

For the Claude API's Compliance API, the Delete file endpoint (`DELETE /v1/compliance/apps/chats/files/{claude_file_id}`) lists two headers. The first, `anthropic-version`, is a string and is not marked optional, so her wrapper should send it on every call; the documented example uses `anthropic-version: 2026-10-21`. The second, `x-api-key`, is an optional string. The example request leaves `x-api-key` out and carries an `Authorization: Bearer` header with the Compliance API key. Priyanka should test the function only on files she can afford to lose, because each deletion is permanent.